An account executive at a translation agency returns from three weeks of leave. He can't remember where each client conversation stood, which deals have gone quiet, or what to say in his next emails. The agency tracks its clients in Salesflare, a customer relationship management (CRM) system.

Three uses of the Salesflare connector for Claude fit his situation. It can summarize relationship history, identify deals that need follow-up, and prepare better outreach based on real CRM context. He can ask Claude for a summary of a client's history, then for the deals needing follow-up, then for help preparing a message to one of them. The connector brings his CRM context into Claude, and its marketplace listing says this lets sales teams "work faster while staying grounded in their actual Salesflare data."